**Why did the fallback model ignore my effort and thinking settings?**

*Using server-side fallback on the Claude API. The fallback's answer clearly didn't follow my effort setting, yet nothing errored. How do I control this?*

Put the setting on the `fallbacks` entry for that model. In server-side fallback (beta `server-side-fallback-2026-07-01`), `fallbacks` can be a list of entries naming the models to try after a refusal, and an entry can carry its own effort or thinking setting.

The silence has a simple explanation. When the fallback model doesn't support a value, that setting drops to the fallback model's own default, and the API returns no error about it. Choose a value on the entry that the fallback model supports.